A freelance developer setting up tooling for a design studio wants to add one colleague from the terminal, as a quick trial before writing any real code. A single curl command to the Claude API's Create Invite endpoint does this. The endpoint invites someone to the organization by email address:

```bash
curl https://api.anthropic.com/v1/organizations/invites \
    -H 'Content-Type: application/json' \
    -H 'anthropic-version: 2026-10-21' \
    -H "Authorization: Bearer $ANTHROPIC_API_KEY" \
    -d '{"email": "user@example.com", "role": "user"}'
```

The `-d` flag carries the JSON body, and the three `-H` flags set the content type, the API version and the credentials. The trial creates a real invite. On plans with a finite pool of purchased seats it consumes a seat, and repeating the command while the first invite is still pending returns the 400 error `invite_already_exists`.